**zoom-meeting-sdk-windows: converting YUV to MP4**

In the partner-built Zoom plugin of anthropics/knowledge-work-plugins, the zoom-meeting-sdk-windows skill supplies an ffmpeg command that turns a raw YUV video file from the Zoom Meeting SDK for Windows into an MP4. The frame size 1280x720 is the skill's example value:

```cmd
ffmpeg -video_size 1280x720 -pixel_format yuv420p -f rawvideo -i output.yuv -c:v libx264 output.mp4
```

The flags before `-i output.yuv` describe the headerless input, and `-c:v libx264` comes before the output file name `output.mp4`.